Everything provisioned by `customer-bucket-setup-gcs.tf`, the Terraform file behind Google Cloud customer-owned storage in Enterprise Frontier Safeguards (beta), is meant to stay in its original state. The file's rules, roles, grants and labels must not be edited or removed. Versioning has to remain on, and no lifecycle rule that deletes objects may be added to the bucket. A change to these resources can lose data or end Anthropic's access to the bucket.